**Tracing a lost thinking block back to application code**

Finding the code that edited a conversation takes work on the client, because the Claude API's reports on preserved thinking (Opus 5.5+ and Claude Mythos 5.2, for example) stop at the request. What wrote the edit comes from scanning the harness code. What changed comes from diffing two consecutive requests. Where to look is hinted by `pattern` and `changed_validated` in an unpublished response header that may be absent. No source line appears in any of the three reporting surfaces: the 400 text, `input_transformations`, or that header, `anthropic-thinking-prefix-mismatch`.